**Q: I've been hunting around for the place to sign Anthropic's DPA for our Claude API account. With other vendors I had to sign a form and send it back, so I assumed it works the same way here. Where do I sign?**

Acceptance works differently with Anthropic. You accept the Data Processing Addendum (DPA) by accepting Anthropic's Commercial Terms of Service, because the DPA is automatically incorporated into those terms. Once the Commercial Terms of Service are accepted, the DPA is accepted too. That holds for commercial products such as the Claude API and Claude for Work.

The caveat is third-party access. Whenever you use Claude through a third-party platform or service provider, that use is governed by the platform's own terms of service.